**"An auth banner is not an outage" (Small Business plugin)**

"An auth banner is not an outage" is a rule in `crm-of-record.md`, a shared file of Anthropic's Small Business plugin in the anthropics/knowledge-work-plugins repository. It means that an authentication banner on a CRM connection doesn't by itself show that the CRM is down. Skills are told to probe with one cheap read before they declare the CRM unavailable and fall back to CSV.